`BetaManagedAgentsMemoryStore` is the object that the Claude API returns from its beta Retrieve a Memory Store endpoint, `GET /v1/memory_stores/{memory_store_id}`. It represents one memory store in Claude Managed Agents, meaning a named container for agent memories that is scoped to a workspace. Its `type` field holds the string `"memory_store"`.

```json
"type": "memory_store"
```